Three IT administrators share a rota, and they keep a chat thread to tell each other who has pulled the organization's Claude audit log and for which dates. Last week nobody posted, so Priya can't tell whether the export was requested, downloaded or forgotten.

The Claude API's compliance activity feed, `GET /v1/compliance/activities`, records those two steps as separate activity types. `audit_log_export_started` appears when an export is initiated, with optional `from_date` and `to_date` fields for the start and end of the export range. `audit_log_export_accessed` appears when the export file is accessed or downloaded via its signed URL. Priya can request both at once:

```
GET /v1/compliance/activities?activity_types[]=audit_log_export_started&activity_types[]=audit_log_export_accessed
```

The date range is only on the started activity, and either date may be missing or null. Both types carry an `actor`.